**Passing blocks to a system message in C# (Claude API, SDK v13)**

Code that assigned a `List<ContentBlockParam>` or a `List<BetaContentBlockParam>` as a system message's content needs a change in Anthropic's C# SDK v13, which uses API version `2026-10-21`, because that conversion is gone. Supply a plain string or a list of the narrower block type. Outside beta the elements are `TextBlockParam`, and in beta they are `SystemMessageContentBlock`. System messages now have dedicated content classes that define these choices: `SystemMessageParamContent` for the standard types and `BetaSystemMessageParamContent` for the beta ones.